With `{"type": "auto"}` as the `tool_choice`, a Claude API request can still aim at one specific tool on models that return a 400 for the forcing types `any` and `tool`, such as Claude Fable 5.2 and Claude Opus 5.5. Three steps are involved:

1. State the expectation in the prompt: "Use the get_weather tool to answer".
2. Check whether a call was made and retry if not, because `auto` guarantees none.
3. Add `strict: true` to the tool, which keeps the arguments schema-valid when `stop_reason` is `tool_use`.